A freelance web developer broke her laptop's secure shell installation during a cleanup, so the program wouldn't start. Claude Desktop kept connecting to her clients' servers anyway. She has since repaired the installation, yet the app, open since before the repair, still doesn't seem to use it.

This is a fallback in Claude Desktop's SSH remote sessions. If the device can't start the OpenSSH client, the app's built-in SSH client makes every connection until Claude Desktop restarts. The fallback has two conditions: `sshTransport`, which selects the client, is unset or `auto`, and `sshClientPath`, which pins a specific `ssh` program, is unset. She has configured neither, so both conditions hold. Restarting Claude Desktop ends that period. The switch covers every connection, including hosts she hadn't yet opened when the failure occurred.